**Three of our organizations share one billing account in Claude for Government. How do we stop one of them from taking all the seats or using up the balance?**

Tenant administrators, the people who manage your agency's overall deployment, have a control for each concern. For seats, they divide the billing account's seat pool among the organizations that the account funds. For credits, they can set per-organization spend caps, which control how much any one organization draws from the shared balance. If you need one group's usage to never draw down another group's balance at all, those organizations need separate billing accounts, which Anthropic sets up with your agency.